**Decision Guide: Is It an Adverse Event, and Is It Unexpected?**

These questions draw on FDA-Clinical-Protocol-Template.md, the protocol template in the clinical-trial-protocol skill of Anthropic's anthropics/healthcare repository. AE stands for adverse event, and IB for the Investigator's Brochure.

**1. Was the condition already present at screening?**
The template's customizable example text for section 8.3.4 treats such a condition as baseline and does not report it as an AE. If the participant's condition deteriorates at any point in the study, it is recorded as an AE.

**2. Is the AE more severe than what the reference document lists?**
If so, it is unexpected. The template's illustration is hepatic necrosis when the IB or package insert refers only to elevated hepatic enzymes or hepatitis.

**3. Is the AE more specific than what is listed?**
Greater specificity also makes an event unexpected. Cerebral thromboembolism and cerebral vasculitis qualify when the IB or package insert names only cerebral vascular accidents.

**4. Is the AE mentioned only as a class effect or as an anticipated effect?**
The IB, package insert or device labeling may describe an AE or suspected adverse reaction as occurring with a class of drugs (or other medical products). It may instead describe it as anticipated from the study intervention's pharmacological properties or other characteristics. In either case, the template's definition in section 8.3.3.3 calls the event unexpected when it is not specifically mentioned as occurring with the particular study intervention under investigation.

Question 1 rests on example text that a protocol team may tailor or delete. Questions 2 to 4 rest on the template's instructional definition of "unexpected."